`claude plugin tag` is the Claude Code shell command that marks a plugin release in git. It creates an annotated git tag whose name joins the plugin's name and version with two hyphens and a `v`, in the form `<name>--v<version>`. Version 1.0.0 of a plugin called `formatter` gets the tag `formatter--v1.0.0`. Before it tags anything, the command checks that the plugin's manifest, `plugin.json`, and any marketplace entry that lists the plugin agree on the version.

```bash
claude plugin tag [path] [options]
```